# From Rep to Draft: Steps 1 to 4 of material-contract-schedule

**Starting point.** The purchase agreement includes a representation that "Schedule 3.X lists all Material Contracts." The material-contract-schedule skill, from the corporate-legal plugin in Anthropic's claude-for-legal repository, builds that schedule by showing which contracts are material under the agreement's definition, in the format the agreement requires.

**Step 1: get the definition.** Claude is told to pull the definition from the agreement and read its prongs, the individual conditions for materiality. The skill's common categories are dollar-value thresholds (annual or aggregate), term length, change-of-control or anti-assignment provisions, exclusivity or non-competes, top N customer or supplier contracts, real property leases, in-bound and out-bound IP licenses, related-party agreements, government contracts, and contracts outside the ordinary course. The agreement's own list controls, and these categories do not substitute for reading it. The skill adds that stock, asset or merger structure can change a prong's interpretation. Overlays for healthcare, defense, financial services, telecom and government contracting can add consent requirements outside the agreement. In those deals Claude is to research the anti-assignment or novation rules and cite the controlling one.

**Step 2: apply it.** Each contract reviewed in diligence gets a table row with the columns "Contract", "Meets prong(s)" and "Include".

**Step 3: gather data.** The fields for each included contract are pulled from existing diligence extractions.

**Step 4: format.** The draft matches the agreement's other schedules, usually a numbered list or table and sometimes split by contract type. The template's sub-parts include customer contracts, supplier contracts and real property, and each entry gives the title, date, parties and a VDR (virtual data room) path.